**Worked example: finding out who wrote a memory version on Amazon Bedrock**

Suppose a developer using the beta Managed Agents API on Amazon Bedrock wants to look through a memory store's versions and label each by its writer.

**Step 1: list the versions.** The developer calls List Memory Versions, substituting the store's identifier for `{memory_store_id}`:

```
GET /anthropic/v1/memory_stores/{memory_store_id}/memory_versions
```

**Step 2: fetch one version.** To look at a single version, the developer calls Retrieve a Memory Version. It is also a GET request, with the version's identifier added as the last path segment:

```
GET /anthropic/v1/memory_stores/{memory_store_id}/memory_versions/{memory_version_id}
```

**Step 3: interpret the writer.** The type that describes who wrote a memory version is `BetaManagedAgentsBedrockMemoryActor`. The developer reads its `type` value and sorts each version into one of three cases:

1. The writer is a `session_actor`. This is how a write made through a memory tool is recorded, so the developer labels the version as a memory tool write.
2. The writer is the caller of the API. A write made through the API is recorded this way, with the fields that `created_by` has on a memory store, and the developer labels the version with that caller.
3. The `type` is one the developer's code does not know. The API reference says to treat such a value as an unknown writer, so the label is simply "unknown writer".